**Q: Which header do I need to get Claude to summarize my conversation when I ask it to?**

Send the beta header `compact-2026-09-04`. The feature is called on-demand compaction, and it is in beta on select models. Your application sends the conversation through the Messages API with this parameter, and Claude returns a summary in place of a reply:

```json
"compaction": {"type": "summarize"}
```

The response contains one `compaction` block, which holds the readable summary and a signature. The header requirement continues after that first call: each later request that includes the signed block in `messages` also has to carry `compact-2026-09-04`.